A person who keeps data in a MotherDuck data warehouse and wants an AI assistant connected to it can find an integration for that purpose in the Claude marketplace. It can be added to Claude directly from its listing. The entry is named MotherDuck, and the tagline that accompanies it reads "Get answers from your data".